**I just saved an nda-first-review skill in Claude. Can I go straight to using it on live NDAs, or should I check it somehow first?**

Test it once before relying on it. Start a new chat in your NDA playbook project, the Claude project that holds your playbook files and instructions. Attach the same NDA you reviewed when you created the skill, type `/nda-first-review`, and compare the new review with the original one. Using the same agreement gives you a known result to check the skill against. For each NDA after that, follow the same routine with the new draft: new chat in the project, attach the file, type `/nda-first-review`.